Only one of the two ID forms in a chat message's `generated_files` array works on the Claude Compliance API's file endpoints: `claude_file_...` passes and `claude_gen_file_...` is rejected. The same endpoints, found under `/v1/compliance/apps/chats/files/*`, also handle IDs in the `files` array and project file IDs such as `claude_proj_file_...`. A loop that sends each generated file there will therefore fail on any `claude_gen_file_...` entry, and the failure is a 400 `invalid_request_error` beginning `Invalid claude_file_id format`.